# How to give Chat and Cowork unified to selected members on Claude Enterprise

The new unified Claude experience on Enterprise plans starts every conversation as a chat and continues it in an Anthropic-managed cloud sandbox when a task needs to run code or work with files. Admin settings call it **Chat and Cowork unified**. A role grant works only while the organization-level setting is also on, and that setting immediately covers everyone with the User, Admin, Owner or Primary Owner role. The order of steps therefore matters.

1. **Move excluded members first.** Put anyone who shouldn't have the experience on a custom role with Chat and Cowork unified turned off. A newly created role starts with All capabilities, which includes it, so change that.
2. **Turn on the organization setting.** As an Owner or Primary Owner, switch on Chat and Cowork unified in Organization settings > Capabilities. The activity feed records the change.
3. **Clear the exclusion role.** A list opens with every eligible custom role (one with both Chat and code execution selected) already selected. Clear the role from step 1, then confirm.
4. **Grant a custom role.** Open the role under Organization settings > Roles, go to Capabilities, and turn on Chat and Cowork unified.
5. **Assign members.** Give the role to the people who need access. Syncing role membership through SCIM lets you add them in waves.

An organization that is still on by default, where no admin has switched the organization setting either way, gets the experience on eligible roles on December 8, 2026, even on roles where it was turned off.

To revoke access, remove the member's role or turn the setting off. Claude checks access on every request, so either change takes the experience away from that member.